The Claude Desktop beta for Linux, announced by Anthropic on June 30, 2026, runs on two distributions, Ubuntu and Debian. It supports two processor architectures, x64 and arm64. Claude Desktop is Anthropic's app for Claude, and on these Linux systems it offers chat, Claude Cowork, and Claude Code in one place.